# Before and after: giving Claude the time without losing the cache

A scheduling assistant written in Python for `claude-opus-5-6` rebuilt its system prompt on each Claude API call:

```python
system = f"You help plan meetings. Current time: {datetime.now()}"
```

Cache diagnostics, which compares each request with the previous one, reports `system_changed` for this pattern, because a timestamp makes `system` differ on every turn. Request IDs and other per-request values do the same. The rewrite freezes the system prompt and carries the time in the outgoing `user` message:

```python
from datetime import datetime
import anthropic

client = anthropic.Anthropic()
SYSTEM = "You help plan meetings. <document>...</document>"
messages = []
prev_id = None

for ask in ["Find a free hour.", "Move it later."]:
    messages.append({"role": "user", "content": f"[{datetime.now()}] {ask}"})
    response = client.beta.messages.create(
        model="claude-opus-5-6",
        max_tokens=1024,
        cache_control={"type": "ephemeral"},
        system=SYSTEM,
        messages=messages,
        diagnostics={"previous_message_id": prev_id},
    )
    if (
        response.diagnostics is not None
        and response.diagnostics.cache_miss_reason is not None
    ):
        print(response.diagnostics.cache_miss_reason.type)
    messages.append({"role": "assistant", "content": response.content})
    prev_id = response.id
```

Three details keep the diagnosis working. `prev_id` begins as `None`, the opt-in value for a first turn. The last two lines store the assistant's content and advance the id, so the next request is checked against the newest response. The `if` tests both `diagnostics` and `cache_miss_reason`, as either one can be `None`, before touching `type`.

If calendar tools join this assistant later, the `tools` array needs equal care. Adding, dropping or reordering tools between turns produces `tools_changed`, and so does `input_schema` JSON that serializes non-deterministically. Send one list in one order every time, and serialize the schemas deterministically, for instance with sorted keys.